**When no new plugin scan can run at all**

Asking for a rescan achieves nothing while a compliance configuration such as zero data retention or customer-managed encryption keys is in place, because no new content scan can run. During that time, store a new version of the plugin: it goes unscanned, and the Plugins API shows `content_scan: null` for it. Getting a new scan is the step for after the configuration has been removed. The sign of this situation is a scan with `status` `errored` and `reason` `null`.